No permission prompt appears while Claude Code evaluates a plugin with `claude plugin eval` (v2.1.269 or later). A built-in tool that requires a grant, such as `Write` or `Bash`, is taken out of the session when `--allow-tools` doesn't cover it. To spot a case that requested a tool it never received, read the progress output, where that tool is listed as `not granted`.